Ines, a backend engineer, wants to try her company's sign-in server for Claude Code on her laptop before it goes to the cluster. She starts it without setting up any storage, and it quits straight away with a config validation error naming `store.postgres_url`.

The server is Claude apps gateway, and it needs a Postgres database to boot. The error means none is configured. The fix is to set `store.postgres_url` in `gateway.yaml`, the file the gateway reads at boot.

For local development, Ines doesn't have to request a database from anyone, because a throwaway container is enough:

```bash
docker run --rm -p 127.0.0.1:5432:5432 -e POSTGRES_HOST_AUTH_METHOD=trust postgres
```

She points `store.postgres_url` at that container and starts the gateway again. This container is a suggestion for local development only.